**How Claude Tag follows a Slack thread**

Claude Tag, the Claude app for Slack, follows the whole conversation in a thread once it has been mentioned there. Because of this, it may reply to messages in the thread that weren't addressed to it. To stop that, reply in the thread with an instruction such as "only respond when I @-mention you". Claude follows that instruction for the rest of the thread.